To make Claude Opus 5.6 (`claude-opus-5-6`) answer in French whatever language the user types in, state that rule once in the system prompt, which keeps it stable across turns. With the Anthropic Python SDK, a Messages API request doing so looks like this:

```python
client = anthropic.Anthropic()

message = client.messages.create(
    model="claude-opus-5-6",
    max_tokens=1024,
    system="Always respond in French, regardless of the language the user writes in.",
    messages=[{"role": "user", "content": "How do I reset my password?"}],
)
```

The argument that fixes the response language here is `system`.